Eric Pace, Head of AI at Cox Communications, relied on repetition to win over skeptics of extending machine-learning models. He told Anthropic in a Q&A dated June 25, 2026, that people who hear about extending ML models ask what you are even talking about. His answer: "you tell the same story a thousand times, you get Claude to help you rewrite it, and you have the conversation once more." When the idea clicked in the room and ideas began to flow, he said, it was time to build something together.